Some experimental features and new model capabilities on Claude Platform can be used ahead of their arrival in the standard API. The mechanism that grants this early access is the beta header. Claude Managed Agents webhooks show the pattern: these event notifications are in beta on the Claude API and Claude Platform on AWS, and the beta header that goes with them is `managed-agents-2026-04-01`.